**Q: What does the Statement Auditor template in Anthropic's financial-services repo actually do?**

It audits pre-generated LP statements before they are distributed. Statement Auditor, whose slug is `statement-auditor`, is one of the managed-agent templates in Anthropic's GitHub repository anthropics/financial-services. A managed-agent template there is a deploy manifest for a Claude Managed Agent, which a platform team deploys behind its own workflow engine.

Two words in that description set the agent's place in the process. "Pre-generated" means the statements already exist when the agent receives them, having come from an upstream system that the template treats as out of scope. "Before distribution" means the audit is a check that happens ahead of sending the statements out.